**Q: I've wired up plenty of integrations. Is the AppFolio Realm-X connector just an API wrapper for Claude?**

The listing in the Claude marketplace says it is more than that. In its words, "Through this connector Claude gets more than just API access – it can talk agent-to-agent with Realm-X and handle multi-step processes from prompt to completion." Two capabilities are claimed there. The first is agent-to-agent communication, in which Claude converses with Realm-X as one agent with another. The second is handling processes that have several steps, starting from the user's prompt and continuing until the process is complete.